**Finding the exact words that support a claim**

An application may want to display the precise passage behind something Claude said, for example when a user hovers over a citation marker. With the citations feature of the Claude API turned on, that passage is delivered along with the response. Each citation carries the supporting text exactly as it stands in the document you sent, and the field to read it from is `cited_text`.